"Claude has already picked the delivery function, so why resend the other 300?" asks the developer of a florist network's ordering assistant, who wants the follow-up request to list that one function alone.

With the tool search tool on the Claude API, a continued conversation sends the same `tools` array as before: the search tool plus every deferred definition, meaning each tool marked `defer_loading: true`. That flag decides what enters the context window of a model such as `claude-haiku-5-5`. It does not change what the request contains. The API needs the definitions server-side to run searches and to expand `tool_reference` blocks, the pointers to discovered tools. Deferred tools load into context only once discovered. A shortened array to reuse on each turn:

```json
[
  {
    "type": "tool_search_tool_bm25_20251119",
    "name": "tool_search_tool_bm25"
  },
  {
    "name": "schedule_delivery",
    "description": "Schedule a bouquet delivery",
    "input_schema": { "type": "object" },
    "defer_loading": true
  }
]
```